**`--capacity` in the process and thread limit calculation**

`--capacity`, the cap on how many sessions a Claude Code self-hosted runner runs at once, is the multiplier for sizing a process and thread limit. Multiply one session's measured peak by it, or by the sum of capacities when several runners share the limit. Add the peak of anything else under the same limit, such as another container in the Pod, and set the limit above that result. A higher limit leaves room for heavier builds, and a lower one stops a fork bomb sooner. Self-hosted environments are in public beta on Team and Enterprise plans.